**Usage report call isn't working with my key. The key is tied to one workspace. Why?**

That scope is the problem. The legacy Usage and Cost API belongs to Claude's Admin API, and any key limited to a single workspace, workspace keys included, doesn't work with it. Use one of three Admin API credentials: a Console Admin API key (it begins `sk-ant-admin01-...`), an access token carrying the `org:admin` scope, or a personal or service account key scoped to the organization. With an Admin API key, the request looks like this:

```bash
curl "https://api.anthropic.com/v1/organizations/usage_report/messages?\
starting_at=2025-01-01T00:00:00Z&\
ending_at=2025-01-08T00:00:00Z&\
bucket_width=1d" \
  -H "anthropic-version: 2026-10-21" \
  -H "x-api-key: $ANTHROPIC_ADMIN_KEY"
```

These endpoints serve Claude Console organizations and are unavailable to Claude Enterprise organizations.